**`CLAUDE_CODE_DISABLE_ULTRATHINK`**

`CLAUDE_CODE_DISABLE_ULTRATHINK` is a variable that switches off Claude Code's `ultrathink` keyword, the word that requests deeper reasoning for one turn. Setting it to `1` disables the keyword together with the in-context instruction that Claude Code would otherwise add. You can define it in your shell or in a settings file, and it requires Claude Code v2.1.316 or later.

```bash
export CLAUDE_CODE_DISABLE_ULTRATHINK=1
```